To see how many tokens a request with tools consumed, a developer reads the response that the Claude API sends back. It states the number of input tokens and the number of output tokens, and tool use requests behave no differently from other requests in this respect. Both numbers appear in the response's reported `usage` metrics.